**`client.files.upload` with a PDF (Python)**

In the Anthropic Python SDK, `client.files.upload` sends a PDF to the Files API. It takes a tuple of file name, file object opened in `"rb"` mode, and the type `"application/pdf"`. The returned object's `id` becomes the `file_id` in a `document` block with a `file` source. This source type is unavailable on base64-only platforms (Amazon Bedrock, Google-managed Claude Models on Google Cloud), and on Microsoft Foundry it needs a Hosted on Anthropic deployment.

```python
client = anthropic.Anthropic()

with open("/path/to/document.pdf", "rb") as f:
    file_upload = client.files.upload(file=("document.pdf", f, "application/pdf"))

message = client.messages.create(
    model="claude-opus-5-6",
    max_tokens=1024,
    messages=[{
        "role": "user",
        "content": [
            {"type": "document", "source": {"type": "file", "file_id": file_upload.id}},
            {"type": "text", "text": "What are the key findings in this document?"},
        ],
    }],
)
```